A logistics company classifies delivery complaints with Claude, and its shared request helper has always included a setting meant to keep answers consistent. The team hasn't adopted API version `2026-10-21`. Even so, 400 errors appear after an engineer changes the model to `claude-opus-4-7`.

Staying on an older API version doesn't make sampling parameters safe. On versions earlier than `2026-10-21`, Claude 4.7 and later models and Claude Mythos Preview can return a 400 error when a Messages API request sends `temperature`, `top_p` or `top_k`. Claude Opus 4.7 falls in that group.

The engineer should remove all three parameters from the helper and guide Claude through the prompt, for example by listing the allowed complaint categories and asking for exactly one. The change also prepares the code for a later upgrade, because starting with API version `2026-10-21`, sending any of those parameters returns a 400 error on every model.